**Code review comments: nightly changelog classifier on the Claude API**

The pull request adds a job that classifies a day's changelog entries, and it touches an older upload helper. These are the reviewer's comments.

**On the submission step.** Batch processing has two halves. The job submits requests to the batch API endpoints in the batch request format, and afterwards it polls for the results. This change implements the first half only and then exits, so nothing ever collects the classifications. Please add the polling step, following `https://platform.claude.com/docs/en/build-with-claude/batch-processing.md`.

**On the upload helper.** It still contains the string `files-api-2025-04-14`. Migration steps for code built on that are documented at `https://platform.claude.com/docs/en/build-with-claude/files.md`, and I'd like them applied here or tracked in a ticket. The helper accepts any file, whereas the Files API has a set of supported types for files that are uploaded and referenced in messages, so add a check. The uploads are useful for one night only, which makes expiration through `expires_in_seconds` worth reading about. Download is part of the same API.

**On the retry wrapper.** Every failure is retried identically. The HTTP error codes have different meanings, and `https://platform.claude.com/docs/en/api/errors.md` supplies retry guidance, so base the wrapper on that.

**On the hard-coded throughput comment.** The number has no stated origin. Rate limits are given by tier and model at `https://platform.claude.com/docs/en/api/rate-limits.md`, and the comment should link there and name both.

**On the upgrade to-do.** When that work begins, `https://platform.claude.com/docs/en/api/versioning.md` has the migration guide URL for each Claude API version.

Requesting changes, mainly for the missing polling.